A solo founder named Devan has mocked up a signup screen for his tutoring app. He has no designer on staff, and he worries that the pale gray labels are hard to read and that the main button gets lost. His workaround so far is texting screenshots to friends.

He made the mockup in Claude Design, the feature for creating visual work by chatting with Claude, and it can critique as well as generate. Claude can review a design for accessibility, contrast ratios, information hierarchy and general usability. Treating it as a design collaborator means asking for that feedback directly in the conversation next to the canvas.

Devan could write, "Review this screen for contrast ratios and information hierarchy, and tell me what hurts usability." He then chooses which suggestions to apply and gives specific instructions, such as "Tighten the spacing between form fields to 8px."